**Briefing: why the closing-checklist skill reads the deal-team summary**

*Subject:* the closing-checklist skill in the corporate-legal plugin of Anthropic's claude-for-legal repository, which maintains the list of items an M&A deal must complete to close.

*The gap it addresses.* Diligence findings arrive as individual extraction memos. The skill's instructions point out that some pre-closing actions can be missed by a mechanical read of those memos one by one. Its two examples are a §280G cleansing vote rolled up across multiple employment agreements and a composite consent package. The `deal-team-summary` skill produces an exec-tier brief that aggregates the findings, and that brief sometimes surfaces such items.

*What Mode 2 does about it.* In Mode 2, the ingestion mode, the skill opens the latest deal-team-summary in the deal folder and reconciles its closing-action items against the checklist. Whatever the summary flags as needing pre-closing action, and the checklist lacks, is appended.

*How a vote is described.* Items pass between skills through a handoff schema designed to cover the full range of pre-closing actions rather than consents alone. For votes and approvals it offers corporate action fields, followed by timing fields:

```yaml
  # Corporate action fields
  approval_body: "[Shareholders | Board | Committee | Regulator]"
  approval_threshold: "[e.g., 75% disinterested stockholder vote for §280G cleansing]"
  statutory_or_charter_source: "[e.g., IRC §280G(b)(5)(B); Charter Art. IV §2]"

  # Timing
  estimated_time_to_complete: "[e.g., 30 days]"
  must_occur_before: "[e.g., closing | signing | end of hiatus period]"
```

The schema's sample threshold is a 75% disinterested stockholder vote for §280G cleansing, and its sample statutory citation is IRC §280G(b)(5)(B). Third-party actions use a separate group of fields: `counterparty`, `guarantor`, `conditions` and `notice_deadline`.